The system prompt in the Claude Cookbook "Tool choice" notebook guides when Claude Haiku 5.5 uses a mock `web_search` tool under `tool_choice={"type": "auto"}`, the setting in which Claude decides whether to call tools. It tells Claude to rely on existing knowledge where possible, to search only when it cannot answer confidently, and to search when a question involves something in the future that hasn't happened yet. It also inserts today's date with Python:

```python
from datetime import date

system_prompt = f"""
Answer as many questions as you can using your existing knowledge.
Only search the web for queries that you can not confidently answer.
Today's date is {date.today().strftime("%B %d %Y")}
If you think a user's question involves something in the future that hasn't happened yet, use the search tool.
"""
```